**Which programs can find the egress proxy**

Whether a command works behind the egress gateway of self-hosted Claude Managed Agents depends on whether it reads proxy environment variables. Sandboxes learn the gateway's location from `HTTPS_PROXY` and related variables, and all their internet traffic has to pass through that gateway. A program that ignores the variables connects to nothing. Check for this before enabling the gateway for agents that build Java projects, because Maven and Gradle are programs of that type.